SEP-2640, the MCP Skills Extension created on 2026-04-23, recommends the `skill://` scheme but does not privilege it. A server MAY serve Agent Skills under another scheme native to its domain:

```
github://owner/repo/skills/refunds/SKILL.md
```

The structural constraints hold whichever scheme is used. The path locating the skill directory still ends in the skill name, and `SKILL.md` is still explicit in the URI. The `skills/list` method, which enumerates the skills a server serves, covers them regardless of scheme.